A manager oversees two squads. One saves its changes to version control many times a day, while the other bundles a lot of work into a few large saves. He wonders whether he can fairly rank their AI-assisted output by counting those saves.

The Claude Code telemetry metric that counts them is `claude_code.commit.count`, which measures commits made with Claude assistance. The Claude Code ROI guide in the `anthropics/claude-code-monitoring-guide` repository rates it medium reliability, because it varies with team commit practices: some teams commit frequently, and others commit in large batches. His two squads show exactly that split, so a higher count from the first may reflect habit alone.

The guide's rating places commits below `claude_code.pull_request.count`, the count of pull requests, which it rates high, and above `claude_code.lines_of_code.count`, which it rates low.